**Q: We've got the plain setup where people mention @claude in a comment and it replies. Could you show me what that workflow turns into on Claude Code Action v1.0?**

Remove the `mode: "tag"` line, since v1.0 detects the mode itself, and move the old inputs into a multi-line `claude_args: |` block with one CLI flag per line. A v0.x step:

```yaml
- uses: anthropics/claude-code-action@beta
  with:
    mode: "tag"
    anthropic_api_key: ${{ secrets.ANTHROPIC_API_KEY }}
    custom_instructions: "Follow our coding standards"
    max_turns: "10"
    allowed_tools: "Edit,Read,Write"
```

The same interactive workflow in v1.0, where each old input has become a flag:

```yaml
- uses: anthropics/claude-code-action@v1
  with:
    anthropic_api_key: ${{ secrets.ANTHROPIC_API_KEY }}
    claude_args: |
      --max-turns 10
      --append-system-prompt "Follow our coding standards"
      --allowedTools Edit,Read,Write
```